**Q: My Claude Code plugin is getting enough agents that I'd like to sort them into subfolders. What does that do to the names they go by?**

Subdirectories change the form of the name. The agent-development skill in the plugin-dev toolkit (anthropics/claude-plugins-official) says that agents are namespaced automatically, and it gives two forms. For a single plugin, the agent appears as `agent-name`. When subdirectories are used, the name takes the form `plugin:subdir:agent-name`, which joins the plugin, the subdirectory and the agent's identifier with colons. The identifier comes from the `name` field in the agent file's frontmatter, which the skill describes as the identifier used for namespacing and invocation.